**`@mcp.tool()` in the MCP Python SDK**

The `@mcp.tool()` decorator goes above a Python function that serves as a tool in the MCP Python SDK. Each tool on the server is written as one such function, with type-hinted inputs and a docstring, the text in triple quotes under the signature. The example below is the top of a tool that finds meeting rooms, taking a day, an hour, and a number of people that defaults to 1.

```python
@mcp.tool()
async def find_available_rooms(
    day: date, hour: int, people: int = 1
) -> dict[str, Any]:
    """Find rooms that are available for one hour and seat enough people."""
    ...
```